**Q: We were planning to sign up for Claude Enterprise ourselves online. I figured we could still get a trial and pay by invoice. Is that so?**

No. Trials and invoicing with net terms are offered only on the sales-assisted Claude Enterprise plan. Self-serve Enterprise has neither, and Team has neither.

Four more items on Claude's pricing page are exclusive to sales-assisted Enterprise: AWS Marketplace availability, consultation, tiered incentives on committed spend, and customer success support at certain spend thresholds. That last one is conditional on spend, as its name says. On self-serve Enterprise, the listed payment options are credit card and ACH, and Team accepts credit cards only.